**`"Bash"` allow rule plus a PreToolUse hook**

`"Bash"` in your Claude Code allow list pre-approves Bash commands so they run without prompts. Pair it with a PreToolUse hook, a custom shell command that runs before the permission prompt, and have the hook reject the specific commands you want blocked. The pairing works because a hook that exits with code 2 stops the call before permission rules are evaluated, so its block wins over the allow rule.